A user who wants a quick overview of what changed in Anthropic's Consumer Terms of Service on April 15, 2024 can find one in the Anthropic Privacy Center. Only the key changes appear in that overview, which is why Anthropic pointed readers to the complete updated Terms of Service as well. The support article holding this summary is titled "Terms of Service Updates".